**Starting a scheduled task ahead of its schedule in Claude Code Desktop**

Suppose a local dependency audit in Claude Code Desktop is set for Monday morning and you want its results today. There is no need to alter the schedule. Open the task's detail page from **Scheduled** in the **Code** tab sidebar (**Routines** under the earlier name) and launch it on the spot with **Run now**. Desktop can skip even this kind of run when the task's model needs usage credits on your plan; switching models or choosing to continue with usage credits lets the task run again.